A summer camp's part-time developer asked the account admin for a one-time credential so that he could regenerate the signing authority behind the enrollment tools. Setup has run, and the admin asks whether to cancel it now.

Not yet. On a Claude Enterprise MCP tunnel, that credential is a setup token, which an Owner creates under **Setup tokens**. It is used when replacing a certificate authority (CA) that setup created. Keep it until a tool call through the tunnel passes its test.

When the test passes, have an Owner revoke it under **Setup tokens**. If the replacement took more than one token, each one you got for it needs revoking, apart from any that are already revoked. A Helm install has one more task at this point: delete any `tunnel-setup` Secret, which is where the token was stored in the cluster.